**Questions and answers: defaults to check when attaching resources to a Claude Managed Agents agent (beta)**

*I connected an MCP server for one tool. What does the agent get?*
It gets every tool the server exposes, since an MCP toolset enables them all by default. Set the toolset's `default_config.enabled` to `false` and switch on the tools you want by name. A tool that the server adds afterward then stays off. Servers that the agent does not use should be removed.

*Which access mode does a memory store have if I choose none?*
The default is `read_write`. Text saved there is read by later sessions as trusted memory. If the agent reads untrusted input, meaning text that someone outside your team can write, choose `read_only` unless the agent has to write.

*Are skills in a mounted GitHub repository reviewed before use?*
No. Any agent with the `read` tool takes skills from the repository's `.claude/skills` directory and loads them as agent instructions without a review step. Mount a repository only if you trust it.

*Can reading an ordinary file bring in other instructions?*
In a cloud environment it can. A `read` call may also load `CLAUDE.md` and `AGENTS.md` files found in that file's directory or in parent directories, up to the working directory of the sandbox. Their `@` references, such as `@docs/setup.md`, are followed to a depth of five, and a target like `@/etc/hosts` is valid because references can point anywhere in the sandbox.

*Is there a switch for the `CLAUDE.md` and `AGENTS.md` loading?*
Nothing short of disabling `read` turns it off. For an agent that keeps `read`, regard each repository, package or archive that outsiders can write as untrusted input.